A platform lead inherits a sprawl of repositories where nobody can say who owns what, and every service is built a little differently. His manager wants automated changes rolled out by next quarter. He wants to know what a large company did first.

Anthropic's case study on Spotify describes a similar starting point. Spotify's codebase needs constant upkeep across thousands of repositories: language modernization, framework upgrades, dependency updates and configuration changes. To manage it, Spotify relies on Backstage, its homegrown internal developer portal (IDP), which standardizes how components are built and ensures clear ownership. That makes the environment more consistent and predictable for developers and tools alike.

The case study puts the reasoning in one line: "You can't safely automate what you don't understand." It credits this foundation with enabling Spotify's first major step toward large-scale, automated code changes.